When a mapping says `$485M → $512M` and the same slide shows `+15% YoY` beside the old figure, the growth rate is probably wrong after the swap. A market share percentage computed from the old value could be stale as well. Neither appears in the mapping, so a plain substitution would ignore them. The deck-refresh skill in the pitch-agent plugin of anthropics/financial-services, which uses these numbers as examples, has Claude list such items under a FLAGGED heading in its plan: "Flag it; don't silently fix it, don't silently leave it."